A reply to a client or counterparty should be read in full before it goes out, and decisions about which emails are important or how to manage a relationship remain with the user. A mailbox holding privileged or regulated data calls for appropriate organizational controls first. Skipping any of these three safeguards falls among the uses for which Claude for Outlook, the Claude add-in for Outlook mail and calendar, is not recommended.